Parallel work and on-the-go coding are the uses that Anthropic names for quick access to Claude Code outside the terminal and editor. Three routes provide that access: the mobile app, a browser and Claude on desktop. A user can also start a coding task from Slack, which Anthropic's Claude Code product page lists as one more place to begin work.